**Path C1 with a STEP file read without CAD**

Path C1 in the claude-for-manufacturing plugin's geometry estimate contract applies when there is a STEP or other 3D file and no drawing. For a STEP file read without CAD, the estimate sets `drawing_revision_priced_to: null`, `origin: customer_step`, `cad_backend: none` and `document_integrity.result: not_applicable`. The integrity `detail` states that the file was read as text without CAD and is unverified.

```yaml
geometry_path: C1
drawing_revision_priced_to: null
model: { origin: customer_step, cad_backend: none, document_integrity: { result: not_applicable, detail: "STEP read as text without CAD (unverified)" } }
```